**A model with no Effort control in the picker**

Users of Claude Desktop on third-party (3P) may find that one model shows no **Effort** control, leaving them unable to change how much thinking it does. This happens with IDs that don't name a specific Claude model, for example a gateway routing alias. The remedy, available from Claude Desktop 4.29.0, is to tell the app which Claude model the ID stands for, which gives the ID that model's controls. Enter that model's ID in the **Claude model behind this ID** field of the in-app configuration window, or set `behavesAs` on the ID's `inferenceModels` entry.